Deepika runs the engineering side of a small logistics startup, and her developers work inside the company's Claude Console organization every day. She has seen the thumbs up and thumbs down ratings and wonders whether anyone in the company decides if her team can use them.

In Claude Console, that decision belongs to an Admin of the account. An Admin can manage the ability of organization members to submit feedback to Anthropic through thumbs up / thumbs down. Since Deepika holds the Admin role, she can control it herself:

1. She opens the Data retention page at platform.claude.com/settings/privacy.
2. She finds Usage data and feedback.
3. She toggles the feedback switch on or off.

If she were not an Admin, she would take the request to a colleague who is one.